Reviewing an incident, Fatima can't see why some failed requests moved to her backup provider while others went straight back to developers as errors.

The Claude apps gateway decides failover, meaning a retry on the next entry in `upstreams`, by status. It fails over on `5xx`, `429`, `401`, `403`, `404` or a timeout, with `404` needing gateway v2.1.198 or later. Other `4xx` errors don't fail over, because they are attributable to the request.

Two exceptions also stop failover:

- A `429` from an upstream with `forward_user_identity: true`, when the request carried the developer's email.
- On gateway v2.1.348 or later, a `403` from Amazon Bedrock to a request that carried a user profile ID, for a reason other than the gateway's AWS credentials or Bedrock IAM permissions. In that case Fatima should check whether Anthropic has restricted or banned that user profile.